**Informatica Data Exploration: what the plugin is and what it opens up**

Informatica Data Exploration is a plugin in the Claude marketplace on claude.com. It takes the form of an MCP server, that is, a server speaking the Model Context Protocol, through which AI agents call outside tools. Its marketplace listing describes it as a "Domain-agent MCP for data exploration and MDM entity discovery in IDMC." IDMC is the Informatica environment in which the server works, and MDM stands for master data management.

The label "domain-agent" fits the way the server is built. It is a wrapper around an Informatica agent, the CLAIRE data-exploration agent, which the listing also calls the Claire discovery agent. The server exposes that agent's skills in two areas, exploring the content of datasets and exploring mastered entities, the entities held under MDM.

According to the listing, an AI agent that uses the server gains direct access to three kinds of material across IDMC. The first is dataset contents, meaning the data that a dataset holds. The second is column-level insights, which concern individual columns rather than a dataset as a whole. The third is MDM golden-record queries, which are queries against mastered records.

These three kinds of access line up with the two purposes in the plugin's description. Dataset contents and column-level insights belong to data exploration, while golden-record queries belong to MDM entity discovery.